**Threats that an MCP authorization implementation must address**

Token theft, open redirection, mix-up attacks and confused deputy attacks all have binding rules for anyone implementing MCP authorization. So do authorization code protection, communication security, Client ID Metadata Document security, and the binding and validation of a token's audience. Authorization is optional in the Model Context Protocol, but an implementation of the 2026-07-28 authorization specification MUST comply with these rules. They are gathered under the title Security Considerations.